At a company holiday party, a warehouse shift lead named Devon was handed a card with a code written inside and a note saying it was good for Claude. He has no email with a button to click, only the code, and he has been hunting for somewhere to type it.

That code belongs to a Claude gift subscription, and it can be redeemed directly without the gift email or link. Devon opens a web browser, goes to claude.ai/gift/redeem, and enters the gift code there. Redemption happens only on the web, so the Claude mobile app won't work for it. The gift can be redeemed by any Claude account, and it expires 365 days after the date it was purchased.